# Three teams ask whether to compile their moderation policy with Claude

The pattern in question comes from a Claude Cookbook guide published on August 13, 2026, "Content policy enforcement with Claude." Claude converts a prose policy into deterministic JSON rules and pulls typed fields out of content, and a Python rule engine reaches the verdict without calling a model.

**A community site with news comments and a forum.** The policy team rewrites its house rules often, has no engineers, and wants to tell users why a post was stopped. Posts are checked again whenever the rules change. This team matches all four signs of a good fit: a policy of its own that changes frequently, verdicts that must be explained to submitters or auditors, content that is re-checked across placements or policy versions, and policy owners who are not engineers. Rules scoped by context suit it as well. In the guide's synthetic `ugc` domain, profanity earned `block` in news comments and only `flag` in the forum. Its ad domain shows the same effect, with a compliant wine ad approved and a wine ad in the email channel blocked.

**An upload service that needs to detect violent content.** This is single-category detection with an industry-standard taxonomy, as CSAM detection is. The pattern fits poorly, and a dedicated classifier is the right tool.

**An analyst sorting one batch of reviews, once.** No policy will change later, and nothing will be re-checked. Compiling rules adds machinery without a payoff here, so a plain classification prompt is the simpler choice.